Moving a Python application to the Anthropic SDK's async client calls for two edits to each tool that the beta tool runner executes for Claude. The function's `def` becomes `async def`, and the `@beta_tool` decorator above it is replaced.

```python
@beta_async_tool
async def get_weather(location: str) -> str:
    """Get the current weather in a given location.

    Args:
        location: The city and state, e.g. San Francisco, CA
    """
    return "Sunny"
```

The replacement decorator, shown on the first line, is `@beta_async_tool`.